Molly Villagra, a product counsel at Anthropic, tagged @Claude in the marketing legal review Slack channel after Claude Tag resolved a flagged newsletter item on its own. She wrote: "Your three bullets are good callouts, but they can all be verified by you. Will you try to verify these things in real time when you flag them in the future?" At her request, Claude Tag added this to its set of instructions for all future reviews, which Anthropic's August 28, 2026 post said allowed it to improve with channel feedback in real time.